Renée administers shared Python environments for a university's data science group. A researcher has asked her to prepare one for a project in which Claude answers questions from departmental documents, and Renée wants to know what each requested package is for before adding it.

The request follows Anthropic's Claude Cookbook guide on Retrieval Augmented Generation (RAG), dated July 2, 2024. RAG is the approach that lets Claude draw on internal knowledge bases. The guide's Python libraries fall into three jobs. The `anthropic` library is how the notebook interacts with Claude. The `voyageai` library generates high-quality embeddings from Voyage AI. Four more, `pandas`, `numpy`, `matplotlib` and `scikit-learn`, handle data manipulation and visualization. The notebook's setup cell also installs `seaborn`, so Renée should include it. Packages alone are not enough, because the researcher needs API keys from both Anthropic and Voyage AI.